**Separating a provisioning script from a status page**

A game studio has two internal tools around its level-testing agent. One script creates and retires environments, and a wall display shows which ones exist. Both share a powerful identity today, and the developer wants the display unable to change anything.

Claude Models on Google Cloud (Anthropic managed) splits environment access through Google Cloud IAM. `environments.get` and `environments.list` (`GET /v1/environments`) are held by all three predefined roles, including the read-only `roles/claude.viewer`, which suits the display.

Five permissions belong only to `roles/claude.user` and `roles/claude.admin`: `environments.create`, `environments.update`, `environments.archive`, `environments.delete` and `environments.processWork`. The last one authorizes the actions of a self-hosted sandbox worker, such as polling for work. The provisioning script should get `roles/claude.user` on the Google Cloud project so that it can call `POST /v1/environments` and `DELETE /v1/environments/{environment_id}`.